**Three calls to learn, one call to change**

An agent can spend most of its tool calls collecting information and very few changing things. One worked case had a ratio of three to one: two file reads and a test run supplied information, while one file update was the only modification. That sequence of four calls came from Claude Code as it added a corner-case test for `document_path_to_markdown` in a Claude Academy lesson.